Default effort is the value that the `effort` parameter takes on the Claude API when a request does not set it. The parameter steers how much a model thinks under adaptive thinking, and its default varies by model:

- `high`: Claude Fable 5.1, Claude Fable 5.2
- `medium`: Claude Opus 5.6, Claude Sonnet 5.6, Claude Haiku 5.5

Some Claude models have no default effort value listed at all. Those models don't support the effort parameter.